Looking for where to start paying for Claude Pro once you are logged in? The menu behind your name or initials, in the lower left corner, has a "Settings" entry. Inside Settings, the Billing page (claude.ai/settings/billing) holds the control you need, a button labeled "Upgrade plan". New users and existing free users both use this same route.